**I'm moving our release gate hook into Claude Code managed settings. Can I keep pointing it at `${CLAUDE_PROJECT_DIR}/.claude/hooks/release-gate.sh`?**

Change the path when you move it. `${CLAUDE_PROJECT_DIR}` points at the engineer's own checkout, where they could edit the script so that it allows every call, even though the hook entry itself lives in admin-controlled managed settings. Name the script by absolute path instead, in a folder that only an administrator can write to:

```json
{
  "hooks": {
    "PreToolUse": [
      {
        "matcher": "^mcp__.*__release$",
        "hooks": [
          { "type": "command",
            "command": "/opt/example-corp/claude-hooks/release-gate.sh",
            "args": [] }
        ]
      }
    ]
  }
}
```

The script still runs with the environment of the session that starts it, so an engineer who changes that environment can still change the gate's answer.